# Case Study: A Reusable Request Template with Tools in Go

A team wanted one base Claude API request, with two tools, that each caller could adjust. Their first version kept the template as JSON and attached it with `param.SetJSON` (Anthropic Go SDK v1.20.0 or later). Callers then appended messages, and none of those messages arrived. For `MessageNewParams`, attached JSON is sent in place of the struct's body fields, so later edits to those fields are not transmitted.

Since every caller changed the body, the team rewrote the template as a function that builds typed fields.

```go
func baseRequest(schema anthropic.ToolInputSchemaParam, text string) anthropic.MessageNewParams {
	return anthropic.MessageNewParams{
		Model:     anthropic.ModelClaudeOpus5_6,
		MaxTokens: 1024,
		Messages: []anthropic.MessageParam{
			anthropic.NewUserMessage(anthropic.NewTextBlock(text)),
		},
		Tools: []anthropic.ToolUnionParam{
			{OfBashTool20250124: &anthropic.ToolBash20250124Param{
				Type: "bash_20250124",
				Name: "bash",
			}},
			{OfTool: &anthropic.ToolParam{
				Name:        "get_coordinates",
				Description: anthropic.String("Returns latitude and longitude for an address."),
				InputSchema: schema,
			}},
		},
	}
}
```

Each tool gets its own slice element because `ToolUnionParam` is a request union: a struct with an `Of`-prefixed field per variant, of which only one can be non-zero, and that one is serialized. The bash tool occupies `OfBashTool20250124`, with `Type` set to `"bash_20250124"` and `Name` set to `"bash"`. The custom tool occupies `OfTool`.

The description uses the constructor `anthropic.String`. Most optional primitives are typed `param.Opt[T]`, which separates "never set" from "set to zero". Left alone, such a field stays out of the JSON. Assigned through a constructor, it is sent, and that holds even for `anthropic.Int(0)`.